To make Claude Code Review more or less thorough across a whole Claude organization at once, an Owner or Claude Ship admin changes the default on the Claude Ship page in Organization settings. The change leaves alone any repository that carries its own level, and a review that already started is not affected. The steps are to pick a level under **Review level** and then confirm it with **Change level**.